**Origin notes are written by application code**

An origin note is a statement, added by the application's code to a tool result, of where third-party text in that result came from. For an email tool in a Claude async tools application on the Messages API, the result's text might begin:

```text
The following text is the body of an email from an outside sender.
```

The note goes in the same result that passes the text on. It lowers the risk of prompt injection and doesn't eliminate it.